**I've never used a plugin in Claude before. If I add the Semrush one, I just type ordinary questions, right?**

That's right. The Semrush plugin for Claude is used in natural language. Its Claude marketplace listing puts it this way: "All in natural language: ask a question, get a structured answer built on real data." A user might ask about keywords to target or about how a competitor is performing, and according to the listing the reply comes back as a structured answer. The data that the listing credits to Semrush includes 28.6 billion keywords, 808 million domain profiles, 142 geo databases and 43 trillion backlinks.